The Membership section of a Model Context Protocol (MCP) group charter lists the group's current members and their participation levels, if any. Under SEP-2149, created 2025-01-15 and holding Final status, a Working Group or Interest Group leaves it out when no members exist yet. The participation tiers and the membership criteria are not defined in the charter itself, because they come from the governance rules in Section 1.3 of the SEP.